**Stating a skill's purpose inside a command prompt**

Invoking a skill by name, documenting its purpose, making expectations clear and leveraging its knowledge are the four key features of one sample Claude Code plugin command. The prompt documents the skill with a short list under the words "The skill provides:", naming standard documentation templates, API documentation best practices, common patterns for the codebase and quality validation criteria. The skill being described is api-documentation-standards, and the command is `commands/document-api.md`, the skill-integration example of the command-development skill in the plugin-dev plugin, published in anthropics/claude-plugins-official.